BlackRock Advisor Center lets financial advisors use Claude to compare investment alternatives and evaluate potential changes. The connector also supports browsing model portfolios and constructing proposed allocations. Among the prompts its listing suggests are "Show me the impact on risk and cost if I replace this fund", "Compare this client portfolio against this model portfolio", and "Find a model portfolio for a moderate-risk income client".